On Claude Platform on AWS, the beta Add a Telemetry Destination Workspace endpoint is reached through a regional host and a request signed with AWS SigV4. The curl command supplies the AWS access key ID, secret access key and session token, along with an `anthropic-workspace-id` header. `$WORKSPACE_ID` in the path is the workspace being added to the destination's list.

```bash
curl https://aws-external-anthropic.$AWS_REGION.api.aws/v1/organizations/telemetry_destinations/$DESTINATION_ID/workspaces/$WORKSPACE_ID \
    -X POST \
    -H 'anthropic-version: 2026-10-21' \
    --aws-sigv4 "aws:amz:$AWS_REGION:aws-external-anthropic" \
    --user "$AWS_ACCESS_KEY_ID:$AWS_SECRET_ACCESS_KEY" \
    -H "x-amz-security-token: $AWS_SESSION_TOKEN" \
    -H "anthropic-workspace-id: $ANTHROPIC_AWS_WORKSPACE_ID"
```